# Design note: what each deletion removes during a Claude Desktop on 3P move

Three fixes or cleanup actions in a Claude Desktop on third-party (3P) export and import involve deleting something. Their reach differs.

**Deleting chats to shrink an export: removes more than the chat.** When an export exceeds the 20 GB or 5,000,000-file import limit and the dialog has no **Shorten date range** option, the user deletes unneeded sessions from the last 30 days and exports again. Live artifacts, designs, and slide decks made in a chat are deleted with it, so the user saves a copy of each needed one on the old device first.

**Remove under Import history: removes that import's sessions.** A user who imported a file twice to recover attached files skipped for low disk space has two entries in **Settings > Import & export**. Both should stay. Removing the first deletes every session that it brought, not only the copies without files. Removing the newer one deletes the copies that have the files.

**Deleting `import-bundles`: removes only unzipped copies.** The app unzips a chosen export into this folder of the user's application-data directory. If it can't use the folder, the wizard shows **Couldn’t unpack this export** with `UNPACK_FOLDER_BLOCKED`. When waiting a moment and choosing the file again doesn't help, an administrator has the user quit the app, since closing the window can leave it running. The administrator then deletes `import-bundles`, whether folder, file, or link, and for a link deletes only the link. The export files remain where they were saved, and importing the same file again recreates the folder. A recurring error goes to the Anthropic representative with the code and a diagnostic report.